**Claude Platform on AWS: self-hosted environment support**

Claude Platform on AWS supports `self_hosted` Claude Managed Agents (beta) environments as well as `cloud` ones. The worker, the process you run to claim work and execute tools, authenticates with AWS IAM (SigV4) or with an API key generated in the AWS Console. Attach the `AnthropicSelfHostedEnvironmentAccess` managed policy to the worker's principal. Environment keys generated in the Console do not work against the AWS endpoint.